**One line that lands in the room**

For roadmap review at a retail analytics company, Ben used to paste a dozen customer quotes under each finding. Executives skimmed past them, and nobody remembered a single one afterward.

His feedback synthesis prompt in Claude Cowork should ask for the single best example per theme. After asking Claude to cluster feedback into 5 to 7 themes, he includes:

```
pull the best verbatim for each
```

A verbatim is a quote in the customer's exact words. The single best quote does more in roadmap review than a wall of evidence. Claude picks the strongest line for each theme and links the rest underneath, so Ben's one-page Voice of Customer brief stays readable and anyone who wants the supporting material can still reach it.